A developer comes back saying "here's what I built," and the result differs from what the designer envisioned. That mismatch, and the back-and-forth around it, is the friction in the traditional handoff from design to development as described by Figma product manager Alex Mullans. According to Anthropic's case study, narrowing the distance between the two disciplines to preserve craft and quality from start to finish is what Figma's collaborative platform does.